The product owner at a maker of industrial pumps has thousands of service reports full of in-house part names and shop-floor shorthand. He suspects that a general model will miss which reports are related, and asks whether one could be adapted to the company's own text.

Voyage AI, Anthropic's preferred provider of text embeddings, offers that. Embeddings are vectors of floating-point numbers whose distance from one another predicts how related two texts are. The Claude Cookbooks embeddings guide says Voyage can fine-tune embeddings for a company, and that it is actively developing more advanced and specialized models beyond `voyage-2` and `voyage-code-2`. The route the guide gives is email: he writes to contact@voyageai.com, the address it lists both for trial access and for fine-tuning on one's own data.